**Q: I'm a new clinic student. In the legal-clinic plugin's California ranges, a demurrer has the same window as an answer, doesn't it?**

Yes, for complaints outside unlawful detainer (UD), which has a row of its own. The California plausibility bands in the legal-clinic plugin, from Anthropic's claude-for-legal repository, put an answer to a non-UD complaint at about 30 days after service, citing California Code of Civil Procedure (CCP) § 412.20 / § 430.40 with a note to confirm. A demurrer or motion to dismiss, which is filed in lieu of an answer, is also put at about 30 days after service, citing CCP § 430.40.

These 30-day figures are rough ranges used to flag a student-entered date for re-check. They are not computed deadlines, and local rules must always be confirmed.